**Q: I'm new to Microsoft Foundry. What should I check before setting a Claude thinking budget?**

*Someone else provisioned it, and I only know it's "Foundry."*

Find out who hosts it, because extended thinking support differs between the two hostings. Extended thinking is the legacy Messages API setting `thinking.type: "enabled"` with `budget_tokens`.

- **Hosted on Azure:** only Claude Haiku 4.5 is listed, as available.
- **Hosted on Anthropic:** Claude Opus 4.5 and Claude Haiku 4.5 are available, while Claude Opus 4.6 and Claude Sonnet 4.6 are deprecated.

Claude Haiku 4.5 is therefore covered either way, whereas a budget on Claude Opus 4.5 is listed only for the Anthropic hosting. For any model that accepts adaptive thinking, use that with an effort level instead. Claude 4.7 and later reject extended thinking with a 400 error.